Bus dispatchers in a school district can't get route changes from Claude, and the developer's first instinct is to inspect certificates. A Claude Enterprise MCP tunnel has three points of failure that are checked in order, and the TLS handshake is the second. The first is the tunnel client's connection to Anthropic.

On Helm, check that each pod is Ready, a state that takes at least one connection. This command lists the gateway pods, and each should show `2/2` under `READY`:

```bash
kubectl -n mcp-tunnel get pods -l app.kubernetes.io/component=gateway
```

On Docker Compose, run the `doctor` command given in the troubleshooting case "The tunnel client never connects", then follow the case that matches its result. Do that even when `doctor` passes. After the connection come the handshake between Anthropic and the proxy, and then the proxy's routing to the MCP server.